A student setting up Claude Code for a class project asks for automation ideas and worries about getting a long list of things that do not fit.

The claude-automation-recommender skill in the claude-code-setup plugin limits this in Phase 3 of its workflow, where the recommendations report is written. It tells Claude to include only 1-2 recommendations per category, the most valuable ones for that specific codebase, and to skip categories that aren't relevant.

The report template has a fixed shape. It opens with a codebase profile:

```markdown
### Codebase Profile
- **Type**: [detected language/runtime]
- **Framework**: [detected framework]
- **Key Libraries**: [relevant libraries detected]
```

Each recommendation then carries a "Why" line with a specific reason. The report closes with two offers: "Want more?" for additional recommendations in any category, and "Want help implementing any of these?" for setup help.